# Decision guide: does your Claude API request need to leave extended thinking?

Extended thinking is the Messages API mode in which `thinking.type` is `"enabled"` and `budget_tokens` sets a fixed thinking budget. Its replacement, adaptive thinking, uses `thinking.type` set to `"adaptive"` and takes its depth from `output_config.effort`. Whether you should switch depends on the model that the request names.

**You call Claude Opus 4.6 or Claude Sonnet 4.6.** Migrate. Requests with a budget still succeed on these two models, but extended thinking is deprecated on both.

**You plan to adopt a Claude 4.7 or later model, such as Claude Opus 5.6.** Migrate as part of the move, because these models answer `"enabled"` with a 400 error. A request that changes only the model name and keeps the old thinking settings fails.

**You call Claude Opus 4.5 or Claude Haiku 4.5.** Leave `budget_tokens` in place. Extended thinking is the only thinking mode these models have, so the budget stays until the workload moves to a model that offers adaptive thinking. Claude Opus 4.5 is itself deprecated and has a retirement date.

| Model | Status of `"enabled"` | Action |
| --- | --- | --- |
| Claude Opus 4.5, Claude Haiku 4.5 | The only thinking mode | Keep `budget_tokens` |
| Claude Opus 4.6, Claude Sonnet 4.6 | Works, deprecated | Move to adaptive thinking |
| Claude 4.7 and later | 400 error | Adaptive thinking replaces it |

To learn how much of a codebase is affected before touching it, use the `/claude-api` command. A prompt that begins `/claude-api check what moving off extended thinking changes in this project`, points to the extended thinking migration page of the Claude Platform docs, and ends with "Don't edit code." asks Claude to check what would break while leaving the code alone.